Giving a Claude API request access to Claude Opus 5.6 as a planning consultant takes one short tool definition. The entry states which model should advise by putting `claude-opus-5-6` in its `model` field, and it carries the name `advisor`. The request's own top-level model remains the executor that generates most of the tokens. The `type` value that identifies this beta, server-side advisor tool is `advisor_20260301`:

```json
{"type": "advisor_20260301", "name": "advisor", "model": "claude-opus-5-6"}
```